An empty result after grepping the `strings` output of `Anthropic.dll` for a snake_case JSON name does not mean that the Anthropic C# SDK lacks the field. Those wire names are stored differently in the DLL and do not surface in that search. The fix is to convert the Claude API field name by hand: capitalize each word, drop the underscores, write the property and compile. By this PascalCase rule, `stop_reason` is read as `response.StopReason`, and `output_tokens` is read as `response.Usage.OutputTokens`.

```csharp
var stopReason = response.StopReason;
var outputTokens = response.Usage.OutputTokens;
```